Finding the name and email address of someone who attested to a Security posture control takes a second lookup in the Compliance API. List organization users provides those details for every current member, and the key for matching is the user ID. That ID, identical to the `actor`'s `user_id` on the attestation activity, is the only identifying detail that the Security posture results response carries about the person, and it sits in `attested_by`.